Effort is a setting on Claude Platform that tells Claude "how hard to work." Anthropic describes its two ends in "Reducing cost and improving performance with Claude Platform": at low effort, Claude generally reaches conclusions faster, and at high effort, Claude deliberates, verifies, and explores alternatives before it answers. The article treats calibrating effort to the task as one of three fixes for cutting cost, alongside prompt caching and removing prompt anti-patterns.